**How `hooks/hooks.json` is built in the `enterprise-devops` example**

Anthropic's claude-plugins-official repository contains a plugin called plugin-dev, and its plugin-structure skill includes an advanced example: a made-up Claude Code plugin named `enterprise-devops`. A hook is an action that a plugin attaches to an event, and this example declares its hooks in `hooks/hooks.json`.

The file has three levels. Its top-level keys are hook event names: `PreToolUse`, `PostToolUse`, `Stop` and `SessionStart`. Under each event sits an array of entries. Every entry pairs a `matcher`, the pattern that says what the entry applies to, with a `hooks` array listing the actions.

Three matcher patterns appear. `"Write|Edit"` matches either of two tools, `"Bash"` matches a single tool, and `".*"` is the catch-all used on `Stop` and `SessionStart`.

Items in a `hooks` array come in two types. With `"type": "command"`, a `command` field runs a shell script. With `"type": "prompt"`, a `prompt` field holds evaluation instructions written in natural language. Whichever type it is, each hook sets its own `timeout`.

Because `hooks` is an array, a single matcher entry can carry more than one action. The `Stop` event demonstrates this, with two scripts and two different timeouts:

```json
"Stop": [
  {
    "matcher": ".*",
    "hooks": [
      {
        "type": "command",
        "command": "bash ${CLAUDE_PLUGIN_ROOT}/hooks/scripts/quality/check-config.sh",
        "timeout": 45
      },
      {
        "type": "command",
        "command": "bash ${CLAUDE_PLUGIN_ROOT}/hooks/scripts/workflow/notify-team.sh",
        "timeout": 30
      }
    ]
  }
]
```

`check-config.sh` is given a timeout of 45 and `notify-team.sh` a timeout of 30, both under the same `".*"` entry.